**Q: Our team wants to ship skills, an MCP server, a few subagents, and config as one installable package. Is the Skills Over MCP Working Group standardizing that format?**

That work sits outside the group's scope. Plugin or bundle packaging, meaning installable bundles that combine skills, servers, subagents, and configuration as a single artifact, is explicitly out of scope for the Skills Over MCP Working Group. Use cases did surface the need, but it belongs to a broader packaging effort.

The group concentrates on how agent skills (rich, structured instructions for agent workflows) are discovered, distributed, and consumed through the Model Context Protocol (MCP). That includes maintaining the official Skills extension, `io.modelcontextprotocol/skills`, in the `modelcontextprotocol/ext-skills` GitHub repository.